# FAQ for finance teams: allocating Claude Enterprise costs

**Can I get spend per person in a spreadsheet?**
Yes. An admin opens the Analytics page, goes to the spend section titled "How much is Claude costing?" on the Overview tab, and clicks "Export spend report". The resulting CSV breaks spend down by user and by model, and is meant for one-off detailed breakdowns.

**How far back does that export go?**
The choices are MTD (month to date), last month, last 90 days, or a custom range. A custom range reaches up to 90 days back.

**We charge costs back to departments. Must we add up user rows?**
No. The Claude Enterprise Analytics API has a cost report that can be grouped by RBAC (role-based access control) group, which gives spend per department with no per-user export.

**What if we allocate by client matter or WBS code instead of department?**
Look at Spend by project, a beta feature for eligible organizations. You add project tags carrying identifiers such as a client-matter number or WBS code, then read spend by tag in Organization settings > Usage > Spend by project.

**Will tagged spend capture everything?**
No. Project tags function only inside projects, and some Claude products aren't covered.

**Can we reconcile tag totals with the invoice?**
Not reliably, because the amounts shown by tag may not match your invoice.

**Who can see the tags?**
Every user in the organization can see tag names and values, so choose them with that audience in mind.